Suppose a library-cataloguing agent runs in a setup where the developer can't add a temporary instruction partway through a conversation, yet librarians still sit through long stretches with no word from Claude.

The usual tool on Claude Platform is the turn-scoped system message, an entry in `messages` with `"role": "system"` and `"clear_at": "next_user_message"` that lasts until the next user message (requests list the beta `mid-conversation-system-clear-at-2026-08-21`). A loop sends one after several silent tool-calling steps.

Where turn-scoped messages aren't available, the alternative is the system prompt: ask Claude there for regular updates. The developer might write, "While cataloguing, give the librarian a short update on your progress at regular intervals." Unlike the reminder, which is timed to arrive only after a silent stretch, this request is in place from the start.